**Q: Some of my tools only look things up, and others modify records. Does single-agent-loop-kit treat the two differently?**

It does. The tool spec template in Anthropic's single-agent-loop-kit, `skill/templates/tool_spec.md`, asks a yes-or-no question about every tool:

```markdown
**Changes something?** yes / no. If yes, it goes behind the harness's approval step.
```

A tool that modifies a record answers yes, so it is placed behind the approval step of the harness, the code that runs the agent. The template attaches that requirement to the yes answer only, and a tool that just looks something up answers no. You make this call while filling in the spec, before writing the tool's code.